**Q: My Agent Skills activation tool accepts any string as the skill name. How do I stop calls for skills that don't exist?**

Constrain the tool's `name` parameter to the set of valid skill names, for example as an enum in the tool schema. If your agent offers `pdf-processing` and `data-analysis`, those two values are the only ones the parameter should allow. The constraint prevents the model from hallucinating nonexistent skill names when it calls the dedicated activation tool, which is the tool (for example `activate_skill`) that takes a skill name and returns the skill's content.

Handle the empty case separately. When no skills are available, don't register the tool at all.